**Usage and Cost Analytics API as the complement to tracing**

The Usage and Cost Analytics API counts Claude API requests whether or not they produced OpenTelemetry spans, typically within 4 hours. That coverage fills two gaps in tracing. Span delivery is best effort, so some spans may never reach your observability platform. Any caller can also leave out a request's spans by turning off the sampled flag in the `traceparent` header it sends. Traces remain useful for debugging requests and for tracking token spend and latency, but a complete record of usage can't be built from them alone.